**What's the minimum I must pass to list Claude Academy enrollments, and what's the biggest page I can ask for?**

No parameters are required on the Admin API's `GET /v1/organizations/academy/enrollments`; all of them are optional. The largest page holds 1,000 enrollments. Three parameters control sorting and size:

- `order_by` takes `created_at` or `updated_at` and defaults to `created_at`.
- `order` takes `desc` or `asc` and defaults to `desc`.
- `limit` takes a number from 1 to 1,000 and defaults to 20.

A bare call therefore returns a page of up to 20, sorted by `created_at` descending. This request sorts by last change, oldest first, at the maximum size:

```http
GET /v1/organizations/academy/enrollments?order_by=updated_at&order=asc&limit=1000
```